For a month-end ranking of its busiest customers, a freight-quoting service pulls Claude usage split into time slices and adds the slices up per broker in a script. The script is long, and three quiet brokers never appear in its input.

The Usage and Cost Analytics API can return the totals directly. Each broker has a user profile under Linked billing, part of Claude Platform OAuth (a Beta Service). To get one row per profile, the service uses an Admin API credential and follows three steps:

1. Call the usage endpoint or the cost endpoint.
2. Group by `user_profile_id` alone, with no other grouping.
3. Leave out `time_bucket_width`.

The missing brokers are expected. Only a profile with usage in the time range gets a row, so the ranking has to fill in inactive brokers from the service's own list of profile IDs.